`project_ids[] holds a value that is not a valid project id.` is one of the messages that the Claude Compliance API returns from `GET /v1/compliance/apps/sessions/remote`, the list of remote sessions (sessions that run in the cloud). It arrives with HTTP status 400 and the error type `invalid_request_error`, and it means that an entry in the `project_ids[]` filter is not a project ID the API recognizes as valid. Other `project_ids[]` filters that the endpoint cannot apply produce the same status and type with different wording. Correct the filter before resending.